**Design note: a preflight check for silent gaps in eval reports**

*Context.* Our Claude app's eval, built with `/claude-api build-eval`, compares variants (versions of the harness) using the claude-api skill's report builder. Some layout mistakes produce no error there, so we propose a small Python check that runs first.

*Gaps to catch.*

- A directory not named exactly `baseline` or `v<N>` is silently ignored. `variant_a` never appears in the report.
- A variant without `results.jsonl` has no scores, perf metrics or tags to show.
- A non-baseline variant without `change.patch` gets no diff view in the Harness Changes panel. The patch is a unified diff of the harness files we edited, cut against our real source paths.
- A non-baseline variant without snapshot pairs gets no cumulative diff against the baseline. Each edited file needs `<name>.before.<ext>` and `<name>.<ext>` in the variant directory.

Missing non-baseline files do not fail the build; the Harness Changes panel just comes out empty.

```python
import re
from pathlib import Path

def check(variant: Path) -> list[str]:
    problems = []
    if not re.fullmatch(r"baseline|v\d+", variant.name):
        problems.append("name will be ignored")
    if not (variant / "results.jsonl").exists():
        problems.append("no results.jsonl")
    if variant.name != "baseline":
        for f in ("change.md", "change.patch"):
            if not (variant / f).exists():
                problems.append(f"no {f}")
        if not list(variant.glob("*.before.*")):
            problems.append("no snapshots")
    return problems
```

*Limit.* The snapshot test only confirms that one `.before.` file exists. A reviewer still has to confirm that every edited file has both halves of its pair.